The "Key Imports" list in the mcp-builder skill's Node/TypeScript guide, from Anthropic's `anthropics/skills` repository, names five imports for an MCP (Model Context Protocol) server built on v1 of the MCP TypeScript SDK. Three come from `@modelcontextprotocol/sdk`: the `McpServer` class and two transports. The other two are `express` and `z` from `zod`. These paths apply to projects already on v1; new servers should follow the v2 guide.

```typescript
import { McpServer } from "@modelcontextprotocol/sdk/server/mcp.js";
import { StreamableHTTPServerTransport } from "@modelcontextprotocol/sdk/server/streamableHttp.js";
import { StdioServerTransport } from "@modelcontextprotocol/sdk/server/stdio.js";
import express from "express";
import { z } from "zod";
```